Chronograph chose Claude Enterprise after evaluating alternative platforms, and Anthropic's case study records three factors that the private equity analytics company's team identified. One was Anthropic's commitment to AI safety, which aligned with strict security requirements for financial services. Another was Claude's reliability for mission-critical applications. The third was the ability of the Model Context Protocol (MCP) to connect multiple business systems.